A streamed progress update can be preceded by a pause of several seconds, and that delay is normal. Progress updates are the short notes that models such as Claude Mythos 5.1 write between tool calls, which an app can show as a status line. They're displayed on the Messages API when `thinking.display` is `"updates"` and the `thinking-display-updates-2026-08-18` beta is sent with the request.